**Writing a log parser for Claude API responses. How do I tell calls Anthropic ran from calls my code must run?**

Look at the block type and the ID prefix. A tool that Anthropic executes, known as a server tool, shows up in Claude's response as a `server_tool_use` block, and its `id` starts with `srvtoolu_`. The prefix exists to set these calls apart from client tool calls, which arrive as `tool_use` blocks and are run by your code. A web search call looks like this:

```json
{
  "type": "server_tool_use",
  "id": "srvtoolu_01A2B3C4D5E6F7G8H9",
  "name": "web_search",
  "input": { "query": "latest quantum computing breakthroughs" }
}
```

The `name` field tells your parser which server tool was called, and `input` holds the arguments, here the search query.